Adam Ward, a field marketer on Anthropic's marketing team, set out four best practices for getting started with Claude Code in an article dated August 24, 2026. The article describes the personalized digest he sends to sales reps each week. His four practices are to start small with something you already do manually, to write instructions in plain language and version each document, to pilot with a small, committed group, and to use feedback to improve the prompt by folding in each correction as an explicit rule.